**Adalat AI's helpline roadmap compared by stage: live, planned, discussed and conditional**

Anthropic's case study on Adalat AI, a legal-tech nonprofit serving courts in India and the Global South, makes several statements about the reach of the nonprofit's Claude-powered court case helpline on WhatsApp. They differ in how far along each one was.

| Stage | What it covered | Whose statement |
|---|---|---|
| Live | The helpline summarized and translated court documents in English, Hindi, Kannada and Malayalam. | The case study |
| Planned | Adalat AI intended to support 10 or more Indian languages and to integrate more deeply with state court systems. | The case study |
| In conversation | The team was discussing expansion to Ghana, Kenya and Zambia. | The case study |
| Conditional | The model could be repeated across the Global South, provided the chatbot first succeeded in India. | Utkarsh Saxena, co-founder and CEO |

The two planned items both concerned India. One widened the set of languages beyond the four then offered, and the other concerned the connection between the helpline and the court systems of individual states.

The last two rows looked abroad. Ghana, Kenya and Zambia were named as subjects of talks that had already begun. The broader claim was Saxena's, and he attached a condition to it: "If the chatbot proves itself in India, the model is replicable across the Global South." He framed the future of the work with Anthropic as a possibility, saying, "The Anthropic partnership could scale with us into common-law jurisdictions serving over two billion people." The two billion figure describes the people those jurisdictions serve, not a count of helpline users.